# How far a plugin version reaches: the `reach` field

The Plugins API lets a Claude Enterprise organization inventory and manage its plugins. One field, `reach`, condenses into a single value how far a plugin version extends on members' machines and beyond them.

A version is `remote` when it declares an MCP server, a CLI, or something counted as one of those. Nothing else it declares changes that value. A version that is not `remote` is `privileged` when it meets one of the conditions below, or when the server could not rule one out. A version that is neither is `contained`. The typical case is a plugin made only of skills, commands, and agents, where no file meets a condition.

Five of the conditions are declarations:

- A hook of any type, including one that posts to a URL.
- A monitor, which is a background command that keeps running during a session. A `monitors/monitors.json` file counts.
- An LSP (Language Server Protocol) server. A `.lsp.json` file at the plugin's root counts.
- A workflow, meaning a script that Claude Code can run. Any file in a root `workflows/` folder counts.
- Settings that the plugin applies to the member's app.

Two more concern Markdown content. Any Markdown file whose frontmatter pre-approves tools with `allowed-tools` qualifies, unless the value is empty or names only tools among `AskUserQuestion`, `TodoWrite`, and `ToolSearch`. A skill or command also qualifies if it has shell command syntax below its frontmatter, because Claude Code can run that command before the text goes to Claude. Text that an argument or plugin option can turn into such a command is included.

Any of these that runs or takes effect does so where the member's session runs, possibly the member's own computer. Some can still send data elsewhere from there, as the URL-posting hook does.